**Q: We call Claude through a cloud provider. Is changing effort with a mid-conversation system message limited to Anthropic's own API?**

No. Per-message effort, which uses a system message to set a new effort level for later turns, is offered on these platforms:

* Claude API
* Amazon Bedrock
* Amazon Bedrock (bedrock-runtime)
* Claude Platform on AWS
* Claude Models on Google Cloud, both Anthropic managed and Google managed
* Microsoft Foundry

Its status is beta on every one of them, and the beta value is `mid-conversation-output-config-2026-07-01`. Supported models differ by platform, so check the model you use. Microsoft Foundry hosted on Azure, for instance, supports Claude Opus 5.5, Claude Opus 5, Claude Sonnet 5.6, Claude Sonnet 5.5 and Claude Haiku 5.5.